**Why am I getting a 400 when I send a `user.message` mid-outcome? I thought steering was allowed.**

Look at why the session stopped. Steering an outcome (a rubric-graded task) with `user.message` is normally allowed in Claude Managed Agents (beta), but two states restrict input. A session waiting on your client (`stop_reason: requires_action`) and a session paused at its budget (`budget_reached`) accept only settle events, meaning events that resolve what the session is stopped on.

In either state, a steering `user.message` is a 400, and so is a chained `user.define_outcome` meant to start the next task. Resolve the pause before sending them. One exception applies: with async tools, the steering `user.message` is usually accepted at `requires_action`.